Incident rollback for a Claude Enterprise responder begins when the incident system marks the incident closed, and it has two parts:

1. **Spend limit.** Restore the value recorded before the raise. If the member had no per-user override (an individual cap) beforehand, remove the temporary one with the Spend Limits API call `DELETE /v1/organizations/spend_limits/{spend_limit_id}`.
2. **Group membership.** Take the member out of the incident-responders group with `DELETE /v1/organizations/rbac_groups/{rbac_group_id}/members/{user_id}`.

Deleting an override returns the member to their inherited group, seat-tier or organization default, or to unlimited if no default exists.